**Who tracks which content block a preview fragment belongs to?**

When a Claude Managed Agents (beta) stream previews a message while the model is still generating it, text arrives in pieces, each tagged with a content-block position. Doing this by hand means holding a temporary map keyed by `(event_id, index)` and appending every piece to the right entry. A developer who does not need custom bookkeeping can leave the block tracking to the SDK. Any SDK that supports `event_start` and `event_delta` events ships an accumulator helper that manages `index`, written `Index` in Go and C#.